The watcher for an astronomy-club Q&A tool already lists the cases that Anthropic sends for review. Version two should also submit the team's answer, and the developer assumes that a second credential with write permission is required.

With the beta Safety Cases API on Claude Platform, the existing key may be enough. Two scopes divide the work:

| Scope | Allows |
| --- | --- |
| `read:compliance_review_cases` | Listing and reading Safety Cases and Safety Notices |
| `write:compliance_review_cases` | Responding to a Safety Case |

A Console Admin API key receives both automatically, with nothing to select, provided it was created while the API was available to the organization. If the watcher runs on such a key, it can respond as well as list. Keys created earlier never gain the access, and keys of a test organization don't get it. The API is part of the Compliance API, which has to be on.